**Quick one: which hook events only let me return extra context in `hookSpecificOutput`? Python Agent SDK.**

The output types for these five events each contain just `hookEventName` and an optional `additionalContext` string: `PostToolUseFailure`, `Notification`, `SubagentStart`, `Stop` and `SubagentStop`. The matching classes are `PostToolUseFailureHookSpecificOutput`, `NotificationHookSpecificOutput`, `SubagentStartHookSpecificOutput`, `StopHookSpecificOutput` and `SubagentStopHookSpecificOutput`.

Fields such as `permissionDecision` or `updatedToolOutput` belong to the output types of other events. For any of the five, set `hookEventName` to the event's name and add the string if you need it:

```python
from typing import Any
from claude_agent_sdk import HookContext


async def on_subagent_start(
    input_data: dict[str, Any], tool_use_id: str | None, context: HookContext
) -> dict[str, Any]:
    return {
        "hookSpecificOutput": {
            "hookEventName": "SubagentStart",
            "additionalContext": "Tests live in the tests folder.",
        }
    }
```